# Questions about Okta and tenant IDs when testing Enterprise Managed Auth

Enterprise Managed Auth, on Claude Team and Enterprise plans, connects users to a connector through identity assertions, which are signed tokens issued by either the customer's identity provider or Claude. A tenant ID is the connector product's own ID for a customer workspace, if it uses one.

**Can any of this be tested before we have a Claude organization?**
Yes, in part. Aim Okta's Cross App Access sandbox (xaa.dev) at your authorization server during development. It checks metadata discovery and the JWT bearer grant.

**What does a test of identity provider-issued assertions require?**
It requires a Claude organization whose users sign in through Okta, and Claude-issued assertions can be tested there too. To build one, sign up for an Okta org on the Integrator Free Plan, verify a domain for your Team organization, and configure SSO. Test users need addresses on the verified domain, and you should sign in to Claude through SSO before running the test.

**Who enters the tenant ID after express admin setup?**
Express admin setup is the flow in which an administrator clicks **Connect** in Claude and your server returns its tenant ID. With Claude-issued assertions, Claude fills that ID in. With identity provider-issued assertions, the administrator adds it in their identity provider.

**What if we haven't built express admin setup?**
Register the issuer URL in your test workspace yourself. For the **Claude-issued** identity source, Claude's auto-connect setup displays an **Issuer URL** to copy, and its **Tenant ID** field takes your workspace's ID if your product has one.